Whenever a deploy stops running containers, a real-estate assistant loses the buyer preferences it had just written down. The assistant is a Claude Managed Agents (beta) agent in a self-hosted sandbox, one container per session, with a memory store (files that Anthropic keeps and the worker syncs to local disk).

`EnvironmentWorker` installs no signal handlers of its own. A killed worker runs no teardown, while a cancelled one skips the final sync but still uploads changed files. The Python entrypoint should therefore translate stop signals into task cancellation:

```python
import asyncio, contextlib, signal
from anthropic import AsyncAnthropic
from anthropic.lib.environments import EnvironmentWorker


async def main() -> None:
    async with AsyncAnthropic() as client:
        task = asyncio.create_task(EnvironmentWorker(client, workdir="/workspace").handle_item())
        loop = asyncio.get_running_loop()
        for signum in (signal.SIGINT, signal.SIGTERM):
            loop.add_signal_handler(signum, task.cancel)
        with contextlib.suppress(asyncio.CancelledError):
            await task


asyncio.run(main())
```

`contextlib.suppress` absorbs the `CancelledError` raised by `await task`. The deploy should send SIGTERM and allow at least 30 s before any hard kill.